A binary file, meaning a file whose contents are not plain text, is a valid input for a Claude Managed Agents (beta) session. Once it is mounted in the session's sandbox, the agent can process it with tools appropriate to its format. It is uploaded the same way as a text file, as in this Python SDK call to the Files API (sessions on Amazon Bedrock get files without the Files API):

```python
file = client.files.upload(file=Path("capture.bin"))
print(f"File ID: {file.id}")
```

The returned ID then goes into the session's `resources` array as `file_id`.